Tomás tried out some automatic checks in his own Claude Code settings and now wants to share them with colleagues as a plugin. He asks whether he can paste the block across unchanged.

He cannot, because the plugin-dev hook-development skill describes two formats. For user settings in `.claude/settings.json`, it gives a direct format, with events at the top level, no wrapper and no description field:

```json
{
  "PreToolUse": [...],
  "Stop": [...],
  "SessionStart": [...]
}
```

A plugin's hooks.json holds the same event structure, but the skill says to wrap it in `{"hooks": {...}}`. Tomás therefore keeps his PreToolUse, Stop and SessionStart arrays as they are and nests them inside a `hooks` field in the plugin's `hooks/hooks.json`.